While tidying her publishing company's Claude Console organization, Adaeze moves through the list of project spaces. She hopes to relabel the one called "Default," cap its monthly spending, or get rid of it altogether, and none of those attempts goes anywhere.

Workspaces are the spaces in a Console organization that separate API resources by use case, and Adaeze has run into the default Workspace, which has fixed restrictions. It cannot be renamed, its color cannot be changed, it cannot be archived or deleted, and no spend limit can be set on it.

To manage the default Workspace, she goes to the API keys page at platform.claude.com/settings/keys and selects "Default" from the Workspace dropdown menu. For a project that needs its own name or spend limit, an Organization Admin can create a separate Workspace.